A podcast producer wants a promo clip with speech only, since she will add her own theme tune and captions afterwards. She has heard that Sora 2 sounds cleaner than Seedance and thinks of dropping the negative instructions from her prompt.

The QuickDesign skill in anthropics/claude-plugins-community says to keep them. Sora 2 Image-to-Video (`sora2-i2v`) has native audio, and its music bed is less aggressive than Seedance's, but it can still layer one in. It also hallucinates subtitles, the same as Seedance, adding text nobody asked for. The skill answers both problems with this line in the prompt:

```
No music score. No subtitles or on-screen text.
```

`No music score.` addresses the unwanted music, and `No subtitles or on-screen text.` addresses the invented captions.